A technical writer at a furniture marketplace is documenting each Claude feature that the shopping assistant uses. One column in her template records how the feature is classified for data handling, and she has reached the live lookups.

Those lookups use Claude's web search tool, called through the `/v1/messages` endpoint with a `web_search` tool. That combination is eligible for HIPAA readiness and for zero data retention (ZDR), with restrictions on ZDR applying to Covered Models. Real-time search results are returned in the API response.

The entry also needs the tool version. `web_search_20260209` and later versions use dynamic filtering, where Claude runs code to filter results before they enter its context, and by default they are not eligible for Legacy ZDR, EFS ZDR or HIPAA readiness. Setting `"allowed_callers": ["direct"]` on the tool turns dynamic filtering off.